"I already knew that" is not scientific evidence, according to the grades 6–8 rules for science argumentation in Anthropic's k12-teacher-skills repository. Students back their claims with what the investigation produced, pointing to particular data points and not only to patterns, while the teacher steers the talk toward the crosscutting concept, or CCC. Updating the class consensus model or tracking board during the talk applies when OpenSciEd use is confirmed. The phase is the Argumentation Discussion of the `k12-lesson-plan-creation` skill's science reference.